Tomás, a graduate student new to investing, is reading about connecting his brokerage account to Claude and notices a well-known stock symbol in the sample prompt. He asks his roommate whether its appearance there means the stock is being suggested as a good purchase.

It does not. The Interactive Brokers (IBKR) listing in the Claude marketplace shows the example "Buy 100 shares of AAPL at a limit of $200" to demonstrate how a user can prompt Claude to draft a trade instruction. The listing states: "Any trading symbols displayed or discussed are for illustrative purposes only and are not intended to portray recommendations." The wording covers symbols that are discussed as well as those that are displayed, so Tomás should read AAPL as an illustration of a request's form. The listing's description closes with the note "Member SIPC."